`AnthropicReadOnlyAccess`, `AnthropicInferenceAccess` and `AnthropicLimitedAccess` are managed IAM policies for Claude Platform on AWS that each contain a `Get*` wildcard. That wildcard matches `GetBatchInference`, so holders can download batch results, and it matches `GetSession`, so they can read a session's conversation history. A fourth managed policy, `AnthropicSelfHostedEnvironmentAccess`, also grants `GetSession`, but it does so explicitly.